**Q: How do I install the engineering plugin from anthropics/knowledge-work-plugins?**

Installation takes two commands, run in order. The first adds Anthropic's anthropics/knowledge-work-plugins repository as a plugin marketplace, and the second installs the engineering plugin from it:

```bash
claude plugin marketplace add anthropics/knowledge-work-plugins
claude plugin install engineering@knowledge-work-plugins
```

Note how the names differ between the two lines. The marketplace command uses the full repository path, `anthropics/knowledge-work-plugins`, while the install command uses the plugin name, an `@` sign and the shorter name, giving `engineering@knowledge-work-plugins`.